**Downloading a custom skill from Claude**

"Download" saves a copy of a custom skill, meaning a workflow package that you created or uploaded to Claude. Go to Customize > Skills, click the skill to view its details, click the "..." button next to the toggle, and select "Download." The option matters before a migration: custom skills don't move when you migrate a personal Claude account to a Team or Enterprise organization, so download any you want to keep first.